Whenever her agency starts a client project, Hannah's Go provisioning bot has to add an entry for the project's Slack channel to the agency's Claude organization. She also wants a weekly inventory of all such entries.

Both jobs belong to the beta `ClaudeTag.SlackChannels` service in the Anthropic Go SDK. `New` creates an entry and `List` enumerates them, and neither takes an ID:

```go
channels := client.Beta.Organization.ClaudeTag.SlackChannels

var params anthropic.BetaOrganizationClaudeTagSlackChannelNewParams
// fill params before calling
channel, err := channels.New(ctx, params)

page, err := channels.List(ctx, anthropic.BetaOrganizationClaudeTagSlackChannelListParams{})
```

The two methods share the path /v1/organizations/claude_tag/slack_channels and differ in HTTP verb. `New` uses POST and returns `*anthropic.BetaClaudeTagSlackChannel`. `List` uses GET and returns `*pagination.PageCursor[anthropic.BetaClaudeTagSlackChannel]`, a cursor-paginated page of that same channel type.